An incident responder who has spent long stretches searching cloud audit logs region by region wonders how fast a search of the whole estate could be. The Vega case study on claude.com reports a measurement. The Vega platform completed a scan across more than 1 billion CloudTrail logs spanning 17 AWS regions in 41 seconds. The comparison point was a 30-minute manual baseline.

The case study presents this speed as what sits underneath Vega's other customer results. It ensures that frontier AI can reason across the entire environment rather than a sample of it. Vega's platform, which has Claude as a reasoning engine, works directly on security data where it lives, without ingestion or centralization.